**I assumed that disabling a model in the claude.ai admin console just writes an `availableModels` list into everyone's Claude Code settings. Is that how it works?**

No, they are two separate mechanisms. `availableModels` is a settings key that lists the models users may select. Organization model restrictions, which Claude Enterprise admins create by disabling models in the claude.ai admin console, travel with the account's entitlements and arrive when Claude Code authenticates. They don't pass through any `availableModels` list. Enforcement also isn't left to the client alone: the server applies the same restriction independently at the moment a session is created. Claude Code v2.1.187 or later is required for organization model restrictions.